The `ant` command-line tool on a crossword-app developer's desktop was installed months ago and has not been touched since. Today he wants to manage members of the studio's Claude Console organization from his terminal, and he wonders whether the old install will do.

Managing the organization from a terminal takes a sign-in with the `org:admin` scope, which yields a short-lived token that reaches the whole organization. That sign-in needs the latest version of the `ant` CLI, so the version check comes first:

```bash
ant --version
```

He compares the output with the newest release listed at github.com/anthropics/anthropic-cli/releases. When his version is behind, he installs the latest one before signing in, for example with the curl installer for macOS, Linux or WSL:

```bash
curl -fsSL https://platform.claude.com/install/ant.sh | sh
```

He also needs the admin role in the organization for the sign-in to work.